**`EACCES` at the end of a manifest error**

When the reason in Claude Code's `Plugin not loaded: its manifest ... was not read` message ends with `EACCES`, the fix is to restore your execute permission on every directory leading to the manifest, `.claude-plugin/plugin.json`. Start with the directories above the manifest. Next, follow each symlink you come across and check the directories that lead to its target as well.